**Printed a Claude response object and spotted `Usage(...)`. Is that an estimate, and what are the two numbers?**

It is the exact token usage for that request. In the Anthropic Python SDK, the response from `client.messages.create()` has a `usage` property, which holds a `Usage` object with `input_tokens` and `output_tokens`.

```python
from anthropic import Anthropic

client = Anthropic()

message = client.messages.create(
    max_tokens=1024,
    messages=[{"role": "user", "content": "Hello, Claude"}],
    model="claude-opus-5-6",
)
print(message.usage)
```

The printed value has a form like `Usage(input_tokens=25, output_tokens=13)`, which describes a request that took 25 tokens in and produced 13 tokens out. Your figures will be those of your own request. For an input count ahead of a request, the SDK has a separate method, `client.messages.count_tokens()`.